**Q: What does `between_tools` do in the thinking setting? Does every Claude model take it?**

It turns off up-front thinking. The setting looks like this:

```
thinking: {type: "between_tools"}
```

Don't assume that a given model accepts it; ask the Models API. On October 15, 2026, the API gained the field `capabilities.thinking.types.between_tools`, which reports for each model whether the setting is accepted. Both endpoints return it:

```
GET /v1/models
GET /v1/models/{model_id}
```

Call the first to survey the models, or the second to check the one model that you're about to use.